`Agent` is the Claude Code built-in tool that spawns a subagent to handle a task. The subagent works in its own context window. The tool has a second behavior that applies only when agent teams are enabled: an `Agent` call that carries a `name` can then launch a teammate in place of a subagent.